Tide questions from sailors reach a harbor chatbot one at a time, and its architect decides that the workspace should never hold files or batches at all. Her current AWS IAM policy on Claude Platform on AWS is the two-action lockdown used for Zero Data Retention (ZDR) workspaces, which denies creation only. Seven more actions make the lockdown complete, three for files and four for batches:

```json
{
  "Effect": "Deny",
  "Action": [
    "aws-external-anthropic:CreateBatchInference",
    "aws-external-anthropic:CreateFile",
    "aws-external-anthropic:GetFile",
    "aws-external-anthropic:ListFiles",
    "aws-external-anthropic:DeleteFile",
    "aws-external-anthropic:GetBatchInference",
    "aws-external-anthropic:ListBatchInferences",
    "aws-external-anthropic:CancelBatchInference",
    "aws-external-anthropic:DeleteBatchInference"
  ],
  "Resource": "arn:aws:aws-external-anthropic:us-west-2:123456789012:workspace/wrkspc_01AbCdEf23GhIj"
}
```

The first two entries are the original pair. Even with nine actions the statement grants nothing, so an Allow policy such as `AnthropicInferenceAccess` must stay attached for the chatbot to answer.